A sports analytics product has a lead agent directing several helpers in one live session. Its developer wants two changes right away: block a rumor site for all of them, and take `bash` away from one helper.

Only the first can be done in the existing multiagent session on Claude Managed Agents (beta). When he updates the session's tools, which requires an `idle` session and replaces the whole `tools` array, new `allowed_domains` and `blocked_domains` lists on the web tools of the agent the session runs also apply to every other agent. Each one picks them up from its next turn.

The helpers' enabled tools and permission policies stay as they were, so that helper keeps `bash`. Changing either of those means updating each agent concerned and then starting a new session.